Changing an organization's API key from a shell takes a bearer credential, a JSON content type, a JSON body and the key's ID in the URL. Put together in curl, with the optional version header added, the call looks like this:

```bash
curl https://api.anthropic.com/v1/organizations/api_keys/$API_KEY_ID \
    -H 'Content-Type: application/json' \
    -H 'anthropic-version: 2026-10-21' \
    -H "Authorization: Bearer $ANTHROPIC_API_KEY" \
    -d '{}'
```

This is the reference example for the Claude API's beta Update API Key endpoint, `POST /v1/organizations/api_keys/{api_key_id}`. The `{}` body can be filled with the optional `name` and `status` fields.